With a fixed budget for speeding up her code review bot on the Claude API, a developer is tempted to skip running the unchanged setup. She already knows how it behaves, she reasons, so the money could go to candidates.

In a measured latency search, where many changes are compared on an eval in stages, that first baseline run does three jobs. Running the current setup twice over the same tasks shows the noise. The run also feeds the pricing of the plan: afterwards the baseline is priced from its measured cost per request, where earlier prices were estimates from token counts in logs or code. Its third job is feeding the check of the eval itself, and that check comes before every search. Skipping the run would leave all three without their input.